An on-call engineer investigating a spending spike asks for Claude cost beginning at 14:37 UTC. The row that comes back says it starts at 14:00, and he wonders whether his parameter was ignored.

It was rounded. In the Claude API's beta Get Cost By Dimension endpoint, each row's `starting_at` is the inclusive start of the period it covers, as an RFC 3339 UTC timestamp. With no time-bucket width set, it is the requested `starting_at` rounded down to the hour. When `time_bucket_width` is set, it is instead the start of that row's time bucket.

```bash
curl -G https://api.anthropic.com/v1/organizations/analytics/cost \
    -H 'anthropic-version: 2026-10-21' \
    -H 'anthropic-beta: analytics-usage-cost-2026-08-24' \
    -H "Authorization: Bearer $ANTHROPIC_API_KEY" \
    -d 'starting_at=2026-09-14T14:37:00Z'
```

The single row from this request has `starting_at` equal to `2026-09-14T14:00:00Z`, so it includes cost from before 14:37.